**Trying what the newer model does differently**

An operations manager at a furniture workshop has spent a week nudging a newer Claude model to imitate the retired one she knew. She still sends it only the simple scheduling questions she always asked.

Anthropic encourages users in a model transition to do more than preserve the features and styles of past models: it also suggests exploring the changes that newer Claude models bring. Newer models often offer improved performance on complex topics, improved brainstorming and collaboration, and better instruction following, among other improvements. These gains may be valuable even though they come with a change, and "often" does not mean in every case.

To find out, she could bring the new model a tangled supply problem, brainstorm a workshop layout with it, or give it a detailed multi-part instruction and check how closely the reply follows it.